**Searching your tools and the web together in Claude**

Some questions are best answered from both a person's own tools and the open web. An in-depth look at target companies for a career plan is one example. The Claude feature that searches across both is Research, available in the chat bar's (+) menu. For a quick, specific answer from the web, Claude's Web Search is the feature to use, while Research is meant for deeper analysis.